A developer building a warehouse stock checker gave a Claude Managed Agents agent a custom tool, meaning a function that her own client runs, to look up inventory counts. Her Python client is one loop over `client.beta.sessions.events.stream(session.id)` that branches on each call's `evaluated_permission`. Whenever the office network drops or the inventory database throws an exception, the agent is left without an answer.

This is the known limit of the simple streaming loop in the beta Managed Agents Python SDK examples. That loop does nothing about a dropped stream or a restarted process, and either a tool error or a failed `events.send` stops it.

Anthropic's reference custom tool loop for Python covers these cases. It rebuilds each call's state from the session's events, retries failed sends, and reports a tool exception as a `user.custom_tool_result` with `is_error` set to true.